**Which Claude Platform feature ties an answer to the specific company document it came from? We're building a policy assistant that retrieves handbook pages first.**

Use search result content blocks, whose `type` is `search_result`. They are meant for RAG (Retrieval-Augmented Generation) applications like yours, where Claude answers from retrieved text and has to attribute each answer to the developer's own documents. You wrap every handbook page or excerpt in a `search_result` block with a `source`, a `title` and the text itself, and you set `"citations": {"enabled": true}`, since citations are off unless you turn them on. Claude then cites those blocks in the same manner it cites web search results, with the difference that the cited material is your handbook. The feature is stable, not beta.